**Q: For Zoom's URL validation webhook I just echo the token back unchanged, right? I think that's all the Zoom plugin's sample does.**

Echoing it is only half of the response. When the `ingestWebhook` example in the partner-built Zoom plugin (anthropics/knowledge-work-plugins) receives Zoom's `endpoint.url_validation` event, it returns JSON with two fields. One is the `plainToken` taken from the event payload. The other is `encryptedToken`, the hex HMAC-SHA256 (a keyed hash) of that `plainToken`, computed with the webhook secret. The example handles this event at the top of the function, before the signature check that other events go through.

```ts
if (req.body.event === 'endpoint.url_validation') {
  const plainToken = req.body.payload?.plainToken;
  const encryptedToken = crypto.createHmac('sha256', secret).update(plainToken).digest('hex');
  return res.json({ plainToken, encryptedToken });
}
```